In "Using LLMs to secure source code" (May 27, 2026), Anthropic advises that when a sandbox is available to run the target, the discovery agent should be asked to build a proof of concept (PoC) for its finding. The PoC can be a script, a crashing input, or a failing test. Building it helps the agent iterate and pin down the finding, and the artifact gives the verification agent concrete evidence to evaluate. Findings that the agent can't reproduce can still be reported, flagged as unproven, to keep recall high.